Customers of a bookkeeping app sometimes get the same "your agent needs input" email twice. The app sends one email for each notification that Claude Managed Agents POSTs to its endpoint, so a retried delivery triggers a second message.

The fix is to deduplicate on the top-level `id` of the Managed Agents webhook payload. That ID, such as `whe_9d5c1f7e...`, is per event rather than per delivery, and every retry carries it unchanged. A repeated ID therefore means the same event has arrived again. The `webhook-timestamp` header is the wrong key, because it is the clock for the delivery attempt.

In a Flask route using the Python SDK, with `seen_event_ids` as the app's own store:

```python
event = client.beta.webhooks.unwrap(
    request.get_data(as_text=True),
    headers=dict(request.headers),
)
if event.id in seen_event_ids:
    return "", 204
seen_event_ids.add(event.id)
```

The `204` acknowledges the duplicate, as any 2xx status does, and the email code never runs for it.